**Q: If our old Postgres box can't negotiate encryption with Cowork after the 2027 change, `psql` will just throw an error and I'll notice, right?**

Not necessarily. From January 4, 2027, shell commands in a Cowork task might not connect to servers that support only finite field Diffie-Hellman key exchange or DSA keys. PostgreSQL clients, `psql` among them, can behave differently: they might connect to such a server without encryption instead of failing. A working connection therefore doesn't tell you that the traffic is encrypted.

To keep a PostgreSQL client in a Cowork task from connecting unencrypted, use this setting or a stricter value:

```text
sslmode=require
```